**I'm fairly new to all this and spotted PlayMCP in the Claude marketplace. I assumed it only covers Kakao services. Have I got that right?**

Not quite. According to the PlayMCP listing in the Claude marketplace on claude.com, you can add a variety of MCP servers to your toolbox, and the Kakao services registered in PlayMCP are included among them. Kakao services are the example that the listing names, but its wording, "a variety of MCP servers, including Kakao services registered in PlayMCP", covers more than those. The listing describes two steps: you add the servers you want to your toolbox, and you use them through the Connector.